Nearly 1 day of work saved per week, or a 15% increase in productivity, is the gain that users of one Claude-powered search and productivity platform reported. The same platform hit 1 billion lifetime queries and saw a 1000% revenue increase. All three figures come from Anthropic's customer story on You.com, which gives them as advancements the company made over the year leading up to the story.